**For CI logs, I want a heartbeat line while a Claude batch runs and a pass/fail tally at the end. Which fields?**

Both come from `request_counts`, an object on the batch that the Message Batches API returns when you retrieve it. Log `request_counts.processing` on each poll as the heartbeat. Once `processing_status` is `"ended"`, read `request_counts.succeeded` and `request_counts.errored` for the tally. In TypeScript, with `client` as an `Anthropic` client and `messageBatch` from `create`:

```typescript
let batch;
while (true) {
  batch = await client.messages.batches.retrieve(messageBatch.id);
  if (batch.processing_status === "ended") break;
  console.log(`processing: ${batch.request_counts.processing}`);
  await new Promise((resolve) => setTimeout(resolve, 60_000));
}
console.log(`Succeeded: ${batch.request_counts.succeeded}`);
console.log(`Errored: ${batch.request_counts.errored}`);
```

Individual requests can also end as `"canceled"` or `"expired"`, which the per-request results show.